**Quick check: which of these does Claude Managed Agents discover as a skill in a mounted GitHub repo?**

```
.claude/skills/SKILL.md
.claude/skills/code-review/SKILL.md
.claude/skills/tools/code-review/SKILL.md
```

Only the second one. Managed Agents (beta) discovers repository skills that follow the pattern `.claude/skills/<skill-name>/`, exactly one directory level deep at the repository root. The first path fails because the `SKILL.md` is bare and has no skill directory of its own. The third fails because the extra `tools/` folder nests it too deeply. Fix both by giving each skill a single directory directly under `.claude/skills`. Then start a new session, since the scan runs once at session start. Repository skills require a cloud sandbox, and they load as agent instructions without review.